A data analyst shares utilities between two of her Claude Code plugins by pointing a component at `../shared-utils` in `plugin.json`. The plugin loads, but that component is missing and she sees this error:

```text
path escapes plugin directory
```

Claude Code doesn't let a plugin declare components outside its own directory. It rejects any component path that resolves outside the plugin root, whether the path is declared in `plugin.json` or in a marketplace entry, and whether the plugin loads in place or from a cached copy. The rest of the plugin still loads without the rejected component.

Swapping the path for a symlink usually won't help, because a symlink leading outside the plugin is rejected too. The exception is links between plugins within one marketplace. Otherwise she needs to keep the component inside the plugin and declare a path that stays there.